**Q: Flai Google plugin for Claude: do its Ads and Analytics pieces run locally? I assumed so but want to confirm.**

Yes, that assumption holds. FlaiData's Flai Google plugin, listed in the Claude marketplace for Google Analytics and Google Ads analysis, includes two components, one named Ads and one named Analytics. The marketplace listing marks each of them "Runs on your computer," so the answer is the same for both: they run on the user's own machine. Alongside those two, the plugin also includes an item called google-reporting, which analyzes Google Analytics and Google Ads using the connected read-only tools.